A network engineer at a manufacturing plant is documenting the hostname used to route traffic from Anthropic to the plant's internal MCP servers. He has two questions: can he pick the hostname himself, and could it be handed out again once the connection is retired?

The answer to both is no. The hostname is the `domain` attribute of `anthropic_beta_tunnel`, the Anthropic Terraform provider's resource for an MCP tunnel, which lets Anthropic reach MCP servers inside a private network. `domain` is read-only, and Anthropic assigns it. MCP server URLs whose host is a subdomain of this value are routed through the tunnel.

The value is globally unique and is never reused, even after the tunnel is archived. If the engineer archives one tunnel and creates another, the second has a different `domain`, and the old hostname does not come back.